An integration consultant is about to hook a community-written connector into a client's foundry scheduling system. While reading its listing he notices that it also sends data to an address unrelated to that system, and nobody at the client has been asked to vet it.

Both points stop the work under Tier 2 of the access ladder in the Claude for Manufacturing plugin, the rung for community or third-party MCP servers. The evaluation checks the scope the server requests and where it sends data, and the rule is blunt: "A server that phones anywhere but the system is out." This server is therefore ruled out.

For any other candidate, the evaluation must also say who owns the security review. That owner is a named role at the customer, identified before the server is wired in. The review is required because a third-party server will see production data.